**I was about to strip the dummy numbers out of my XML template and send Claude empty tags, since they look like clutter. Any reason to keep them?**

Keep them, because they show Claude how each field should be formatted. In Anthropic's sales-report example the template included lines like these:

```xml
<metric name="total_revenue">$0.00</metric>
<metric name="units_sold">0</metric>
<growth>0.0%</growth>
```

Claude filled `$0.00` as `$842,567.00`, keeping the dollar sign and two decimals. The `0` came back as the whole number `15,238`. The `0.0%` placeholder produced `12.8%` for one region and `-2.1%` for another, each with one decimal place and a percent sign. Empty tags would name the fields without demonstrating those number styles.